**The Custom tools extension for the Linear bridge**

Custom tools is an extension for the Linear × Claude Managed Agents bridge that provides host-side execution, meaning the tools run on the host side. It relies on two Managed Agents events, `agent.custom_tool_use` and `user.custom_tool_result`. The CLAUDE.md of the `managed-agents/linear` quickstart includes it among the options Claude offers once the base bridge works, with exact shapes taken from the `shared/managed-agents-*.md` docs in the `/claude-api` skill.